REVIEW.md in anthropics/terraform-provider-anthropic explains why reviewers follow up on breaks that CI's `breaking-changes` job missed: "A break that review finds and the tooling never learns is one a user finds next time." The follow-up is a request for a new check in `tools/tfcompat`, the tool behind that job, or for a provider test where the job cannot see the class of break because it happens while talking to the API.